Some weeks ago, a mobile developer switched off all her Claude Code plugins in one go while chasing a bug. Now a plugin that ships with Claude Code and is normally on is still off, and she wants it back.

The command she ran was `claude plugin disable --all`. Claude Code 2.1.353 changed it to leave alone built-in plugins that are on by default, so running it now won't turn those off. For a built-in plugin that an earlier run disabled, she can re-enable it with this command, putting the plugin's name in place of `<name>`:

```bash
claude plugin enable cc-plugin-<name>@builtin
```